### A session that starts without running its policy executable

Writing just a path string where Claude Code expects an object, or choosing a `timeoutMs` smaller than the allowed minimum (`1000`), doesn't block startup the way a failed helper run does. Claude Code discards the malformed setting, reports it as a dropped entry, and opens the session using whatever other managed settings remain, with no helper executed. Either mistake makes the `policyHelper` value invalid; a correct one looks like this:

```json
{"policyHelper": {"path": "/usr/local/bin/claude-policy", "timeoutMs": 5000}}
```